A screenwriting tool shows dialogue as it is generated and cuts generation at a blank line. Which of those settings survive a move to Claude with the OpenAI Python SDK?

Anthropic's OpenAI SDK compatibility layer fully supports `stream` and `stream_options`, and output length can be limited with `max_tokens` or `max_completion_tokens`. The `model` field needs a Claude model name. The blank-line trick needs replacing, since `stop` works for all non-whitespace stop sequences and a blank line is only whitespace. A visible marker fits:

```python
stream = client.chat.completions.create(
    model="claude-opus-5-6",
    max_completion_tokens=4000,
    stream=True,
    stop=["END SCENE"],
    messages=[{"role": "user", "content": "Write a diner argument. Finish with END SCENE."}],
)
```

The client uses `base_url="https://api.anthropic.com/v1/"` and a Developer API key from the Claude Console.